**Tried `"amount": 20` for a twenty-dollar limit on my Claude deployment budget. Is that the right way to write it in the Python SDK?**

No, on two counts: the amount is a string, and it's expressed in cents. Twenty dollars is `"2000"`. For an existing scheduled deployment in Claude Managed Agents (beta), set it through the update call:

```python
updated_deployment = client.beta.deployments.update(
    deployment.id,
    budget={
        "type": "limit",
        "max_list_cost": {"amount": "2000", "currency": "USD"},
    },
)
print(updated_deployment.budget.max_list_cost.amount)  # 2000
```

The returned object lets you confirm the stored value at `budget.max_list_cost.amount`. Keep in mind that this cap limits each run separately, since the deployment copies it onto every session it starts, and that sessions already running keep the cap they began with.